The quote-build skill in Anthropic's Claude for Manufacturing plugin handles quantity breaks, the different order quantities a customer asks to have priced, in Step 5 of its workflow. It recomputes setup amortization at each requested quantity and shows the setup contribution per unit at each break so that the price spread can be explained. The skill's reasoning is that setup does not scale: it is the same cost across more units, which it calls "the entire reason unit price drops with volume."